A user's follow-up message arrives after `claude-haiku-5-5` declined the opening question and `claude-sonnet-5-5` answered it. The follow-up should go to Claude Sonnet 5.5, because a conversation continues on the model that took over after a refusal. For the app to route it correctly, it needs to have stored that model's ID with the conversation. In the Anthropic Python SDK, the ID to store comes from `response.model`.